**My Alpine Dockerfile switches to a non-root account early on. Where do the worker's shell settings go, and what exactly are the lines? This is for self-hosted Claude Managed Agents workers.**

They go above any `USER` line, so move your account switch below this block:

```dockerfile
ENV histchars=
RUN printf '\nset disable-completion on\n' >> /etc/inputrc
ENV INPUTRC=/etc/inputrc TERMINFO=/etc/terminfo HISTFILE=/dev/null
RUN test -r /etc/terminfo/d/dumb
```

The last line is a guard: it stops the build if `d/dumb`, the terminal description that the worker's `bash` reads, is missing. `/etc/terminfo` is correct for Alpine with `bash` installed. Should you change to another base, such as Debian or Ubuntu, put the directory that holds `d/dumb` there into both the `TERMINFO` setting and the `RUN test` line.